By default, Anthropic refuses a JWT-SVID (the JSON Web Token holding a workload's SPIFFE ID) whose lifetime exceeds 3600 seconds. A workload that uses Idira Secure Workload Access (SWA) to reach the Claude API through Workload Identity Federation therefore needs tokens at or under that lifetime. The value to check is on the SWA trust domain: `jwt.token_ttl` has to be no greater than `3600`.